# Developers and Security Teams Compared: Two Uses of Mend AppSec MCP

The Claude marketplace listing for Mend AppSec MCP, which connects Claude to Mend.io application security (AppSec) intelligence, describes different uses for two audiences. In both cases, a finding is a security issue detected by Mend.io, and remediation is the work of fixing it.

| | Developers | Security teams |
|---|---|---|
| What it offers | Security is brought into AI-assisted development workflows. | Mend.io platform data can be queried directly through Claude. |
| Findings | They investigate findings that Mend.io detected. | They ask Claude to summarize critical findings. |
| Remediation | They work through fixes with the security context Mend already holds about their application. | They ask Claude to identify remediation work that is overdue or blocked. |

Some uses belong to only one column. For developers, Claude can help validate AI-generated code and can check a library before an agent installs it. For security teams, Claude can be asked to compare risk across applications or teams, to surface trends, and to produce executive-ready security updates from their Mend.io data. The listing adds that security teams can get at this data without searching through dashboards or building reports by hand.

The listing gives one tool list for the whole product and does not divide it by audience. Among the tools it names are `mend-code-security-assistant`, `mend-dependencies-assistant`, `mend-findings`, `mend-get-finding-details`, `mend-get-mcp-rules`, `mend-get-projects-tree`, `search_docs`, `mend-cli` and `mend-suppress`.